Staff at the International Rescue Committee (IRC) don't have time to build unique, regularly recurring visualizations for every health facility, according to Kristy Crabtree in Anthropic's Q&A on the IRC's Claude pilot in Burkina Faso. The process is very manual: they go into each facility and transfer figures to Excel. Problems with electricity, connectivity and resourcing, particularly in sub-Saharan Africa, mean those figures often sit on paper first, as aggregate numbers in a notebook called a register.